The `input` of a memory tool `tool_use` block on the Claude API carries a `command` field plus fields specific to that command. Your application reads them to perform the write:

- `create`: `path` and `file_text`
- `str_replace`: `path`, `old_str` and, optionally, `new_str`
- `insert`: `path`, `insert_line` and `insert_text`
- `delete`: `path`
- `rename`: `old_path` and `new_path`

`rename` is the only one of these five without a `path` field, and it moves files and directories as well as renaming them.